**Click path for swapping a key policy**

*I rarely log in to AWS. Someone handed me a finished policy that limits our Claude CMEK key to certain workspaces. Do I have to make a new key, or can I paste this somewhere?*

No new key is required, because an existing key's policy can be replaced in the AWS KMS console at https://console.aws.amazon.com/kms. For your Anthropic CMEK (customer-managed encryption key) key:

1. Open the key and select the **Key policy** tab.
2. Click **Switch to policy view** if that option is shown. Otherwise, continue.
3. Click **Edit**.
4. Put the new key policy JSON in place of the old JSON.
5. Click **Save changes**.

Ask the author whether the key already protects data, since such a key needs one more statement beyond the workspace-limited `AllowAnthropicCMEKCrypto` one.